Claude API is the name of the first-party RESTful API whose base address is `https://api.anthropic.com`. It gives a developer's own code access to two things: Claude models and Claude Managed Agents. With the models, a program can send messages to Claude. With Claude Managed Agents, a program can run agent sessions inside managed cloud sandboxes. Both kinds of work go through this one API.